# Claude Code commands behind the single agent loop kit

The single agent loop kit, published in the GitHub repository anthropics/single-agent-loop-kit, helps move a multi-agent system toward one agent loop that loads skills and tools on demand. Its steps hand several jobs to existing Claude Code commands instead of rebuilding them.

Four of those commands sit under `/claude-api`. In step 1, the baseline, `/claude-api build-eval` builds or extends the eval, the set of tasks on which every change is scored before and after. A fold turns a subagent into a skill and tools in the main agent, and when one comes up short, `/claude-api hillclimb` tunes the skill or tool description. Step 5, upkeep, calls on `/claude-api prompt-audit` to find instructions written for older models. Spending is trimmed with `/claude-api cost-optimize` once the design has settled.

The other two commands concern skills. `/skill-creator` drafts and audits them, and it is installed this way:

```
/plugin install skill-creator@claude-plugins-official
```

`/skill-doctor` shows what each skill costs and how often it is used.

One design choice links the kit's example to these commands. The example, `examples/support-desk`, is a small runnable support agent with a router and six subagents. Its eval runner writes results in the same layout that `/claude-api build-eval` uses, so `/claude-api hillclimb` and its report work directly on what the runner produces.